"Not a black box" is how the README of Anthropic's Claude for Healthcare fraud-detection skill describes the tool, and it makes two traceability claims: each dollar goes back to a deterministic source row, and each adjudication names the policy text behind it. To support this, findings hold the id of a row in the NCCI, PFS, LCD or LEIE reference data. Any finding unable to cite such a row is discarded, so the model never sees it. The mechanism that enforces this is called the citation gate.